**`.claude/skills/` and other extra scan locations**

`.claude/skills/` is scanned by some Agent Skills implementations, at both project level and user level, for pragmatic compatibility: many existing skills are installed there. Implementations may look in further places too. These include ancestor directories up to the git root, which is useful for monorepos, as well as XDG config directories and paths configured by the user.